**Telling a channel manager's credential change from an Owner's**

To work out whether a rotated or deleted credential in Claude Tag was the work of a channel manager or an Owner, check which roles granted the permission for the change. That detail is stored for every credential a channel manager creates, updates, rotates, or deletes, next to the Slack workspace and channel involved. The secret itself never appears. All of this is kept in the organization's audit log, and the Compliance API is how admins read it.